A fitness-coaching app began returning 400 errors the day its developer let slow training-plan calculations run in the background. The cause was a loop that adds `eager_input_streaming` to every entry in `tools` before each request.

One of those entries is now the wait tool, `wait_20261101`, which async tools on the Messages API require so that Claude can wait for a slow result. Among the optional tool properties, the wait tool takes `cache_control` and nothing else. The API returns a 400 error for `eager_input_streaming`, `strict`, `defer_loading`, `allowed_callers` or any other one.

The fix is to skip the wait tool in that loop and send it in its plain form, with its own optional time limit if wanted:

```json
{ "type": "wait_20261101", "name": "wait", "max_wait_seconds": 600 }
```

Async tools need Claude Opus 4.8 or a newer model, such as `claude-haiku-5-5`.